**My judge marks answers wrong for omitting a response field, and I can't find that field anywhere. What happened?** The eval covers our Claude-powered API helper, and the rubric was generated for me.

The rubric may have made the field up. Rubrics are as prone to hallucination as any other generated text, and a line like "the API returns field X" is a factual claim that can simply be false.

Go through the criteria and pick out every one that asserts something checkable. Verify each against the API's docs or the code itself, and do it before the criterion is baked into the grader. Criteria that fail the check need correcting or removing before any more cases are graded with them.